`run_tool` is the tool router in the Python reminder example of the Claude Academy course "Building with the Claude API". It takes the name of the tool that Claude requested and the input Claude provided. The function checks the name, calls the matching function with the input unpacked as keyword arguments, and returns the result. Each tool has one `if` or `elif` case:

```python
def run_tool(tool_name, tool_input):
    if tool_name == "get_current_datetime":
        return get_current_datetime(**tool_input)
    elif tool_name == "add_duration_to_datetime":
        return add_duration_to_datetime(**tool_input)
    elif tool_name == "set_reminder":
        return set_reminder(**tool_input)
```